**Updating idle devices that keep Claude Desktop in front**

Some computers sit idle with a Claude window left in the foreground. An administrator can let a downloaded Claude Desktop update install earlier on those machines instead of waiting out the enforcement window, the 72 hours (or a shorter configured span) after which a restart is forced. The chosen hours need to fall below that window; with a 24-hour window, for example, pick a number under 24. In third-party (3P) deployments, the key for this is `autoUpdaterIdleRestartHours`.